# FXMacroData: an overview of the plugin

FXMacroData is a plugin listed in the Claude marketplace, aimed at macroeconomic and foreign exchange (FX) research. Its listing describes it in one line: "Official economic data, release calendars and actual release times, with source-linked charts, release replays and FX backtests."

The plugin is made of three kinds of component.

**One connector.** The connector is named Fxmacrodata, and it connects to `mcp.fxmacrodata.com`.

**Three skills.** These are `fxmacrodata`, `macro-evidence` and `research-provenance`. The first has the same name as the connector apart from its lowercase initial, so the two are easy to confuse: Fxmacrodata with a capital F is the connector, and `fxmacrodata` in lowercase is the skill.

**Six slash commands.** A slash command is a named task whose name begins with a forward slash. FXMacroData provides these:

- `/connection-check`
- `/currency-context`
- `/macro-brief`
- `/macro-research`
- `/pair-brief`
- `/release-context`

Five of the six commands carry out research on currencies, releases or macro questions. The exception is `/connection-check`, which examines the link to the service. According to the listing, it checks two things: the hosted FXMacroData connection and the no-key USD catalogue.

In total, the FXMacroData plugin has ten listed components: one connector, three skills and six commands.